Marisol runs a language school and wants a recorded pronunciation lesson to play into an online class as though someone were speaking into a microphone. Her developer works in C++ on Windows.

The "Send Raw Data" guide in the Zoom plugin (partner-built/zoom-plugin in anthropics/knowledge-work-plugins) covers this for the Windows Meeting SDK with a virtual microphone. The developer writes a class that implements `IZoomSDKVirtualAudioMicEvent`; the guide's version is `ZoomSDKVirtualAudioMic`, which takes a WAV file name. Registration takes four steps: create the object, get an `IZoomSDKAudioRawDataHelper*` from `GetAudioRawdataHelper()`, pass the object to `setExternalAudioSource`, and then join. The custom audio becomes the meeting "microphone".

```cpp
ZoomSDKVirtualAudioMic* virtualMic = new ZoomSDKVirtualAudioMic("my_audio.wav");
IZoomSDKAudioRawDataHelper* audioHelper = GetAudioRawdataHelper();
audioHelper->setExternalAudioSource(virtualMic);
meetingService->Join(joinParam);
```

Here `meetingService` is the SDK's meeting service and `joinParam` holds the join settings.